**Choosing the right view of a Claude Managed Agents session**

Four features of Claude Managed Agents can come up when someone wants to know what an agent is doing. They answer different questions, so start from the one you have.

**Do you want the reply to appear while it is being written?** Use event deltas. While the model is still producing its response text, they provide live previews of it on the session event stream. A chat window that displays text progressively is a typical use.

**Do you want to ask the agent something while a long tool call is under way?** That is a matter of responsiveness, and async tools address it. They let the agent keep working and respond to your messages during its tool calls. Event deltas preview text, which is a separate job.

**Do you want to follow one agent among several?** In a multiagent session, where the session's agent hands work to other agents, each agent works in a session thread. Four operations are available on threads:

1. List them.
2. Stream one.
3. Interrupt one.
4. Archive one.

Streaming lets you watch a particular agent, and interrupting lets you step in.

**Do you want to review activity and usage?** Open the session viewer in the Claude Console to see what the agent did, and read the per-session usage totals to see what it used.

A research assistant application might combine all four: event deltas for its chat pane, async tools for slow lookups, session threads for a panel of subagents, and the session viewer for the developer's review.